**Q: I've run OAuth servers for years, and ours demands client authentication on every token request. Will it work for Claude Managed Agents grants as is?**

Not without a change. Workload authorization grants for Claude Managed Agents (beta, available by request) are short-lived JWTs that identify an agent, and Anthropic presents them with no client ID or secret. Your OAuth authorization server therefore has to accept JWT bearer token requests, as defined in RFC 7523, without client authentication.

A second capability is also required: the server must let you inspect both the header and the claims of the JWT. You need that access to run the verification checks, such as confirming that the `typ` header is `oauth-wag+jwt` and that the `iss` claim matches a customer issuer you stored.